**Finding out when an OAuth app lost its consent in the Claude API compliance feed**

When the consent granted to an OAuth app is withdrawn, the app can no longer obtain new tokens through that OAuth connection. Don't expect every such event to appear in your own records, because not all revocations are logged, and those performed by the app or by its registering organization show up, at most, in that registering organization. The ones that are logged identify the connection in `oauth_connection_id`, include `oauth_client_id`, and may include a `reason`. In `GET /v1/compliance/activities` of the Claude API, their activity type is `platform_oauth_connection_revoked`.